**Letting Claude look up current conditions for a city**

A weather lookup needs a place and can optionally take a temperature scale. With the Anthropic Python SDK and `claude-opus-5-6`, the entry passed in `tools` marks the place as mandatory and allows exactly two scales:

```python
tool = {
    "name": "get_weather",
    "description": "Get the current weather in a given location",
    "input_schema": {
        "type": "object",
        "properties": {
            "location": {
                "type": "string",
                "description": "The city and state, e.g. San Francisco, CA",
            },
            "unit": {
                "type": "string",
                "enum": ["celsius", "fahrenheit"],
                "description": "The unit of temperature, either 'celsius' or 'fahrenheit'",
            },
        },
        "required": ["location"],
    },
}
```

An input with just `location` fits the schema, while a `unit` of `kelvin` does not. The result is the user-defined tool `get_weather`.